**I want to see my server's stderr and the raw HTTP traffic side by side in the MCP Inspector. I assumed both tabs were always available, so where's the other one?**

They can't be shown together, because each belongs to a different kind of transport. In the MCP Inspector web client, **Network** appears for HTTP / SSE servers and gives the raw HTTP view: status, headers and bodies. **Console** appears for stdio servers and shows the server process's `stderr`. The two tabs never appear at the same time, so a stdio server gets Console and an HTTP or SSE server gets Network. For the JSON-RPC messages themselves, the **Protocol** tab is shown with either type.